A documentary studio feeds Claude hundreds of interview transcripts to build a shooting outline. Its home-made splitter chops the material into pieces, and a config file holds size limits for each model. The developer is adding entries for Claude Fable 5.1 and Claude Mythos 5.1 and wonders whether they need different numbers.

One entry covers both. At their September 1, 2026 launch, the two models shared these specifications:

| Specification | Claude Fable 5.1 and Claude Mythos 5.1 |
| --- | --- |
| Context window | 1M tokens by default |
| Max output | 128k tokens |
| Adaptive thinking | Always on |

The splitter can plan around a 1M token window for the transcripts and up to 128k tokens for the outline. A thinking on/off switch in the config has no role for these models. Claude Mythos 5.1 launched for Project Glasswing participants.